**Pointing the C# client at a different host**

*Terse version: what address does the Anthropic C# SDK call, and how do I swap it?*

Out of the box, `AnthropicClient` sends Claude API requests to the base URL `"https://api.anthropic.com"`. Two settings replace that address. `BaseUrl` is the property on the client, and `ANTHROPIC_BASE_URL` is the matching environment variable, read when the client is constructed with no arguments:

```csharp
using Anthropic;

AnthropicClient client = new();
```

With neither one set, the default stays in effect. If the other host is needed only temporarily, `BaseUrl` can also be changed through `WithOptions`, a method that applies modified settings without affecting the original client.